Which dashboard role suits a product manager who only checks numbers? A furniture-assembly helper app on Claude Platform on AWS faces this question when its PM asks to follow traffic, spending, and remaining headroom.

The Claude Console offers two roles for Claude Platform on AWS. **Developer** grants read access to usage, cost, and rate limit information, which covers everything the PM asked for. **Admin** grants access to all Console pages and settings available for Claude Platform on AWS, so it fits the engineer who runs the account.

The role doesn't settle everything. When the PM later asks why a colleague with the same role sees more under **Agents**, the answer is in AWS IAM. On pages such as **Workspaces**, **Agents**, and **Credential vaults**, what either role can view and manage depends on the IAM policies of the signed-in principal.